# Decision guide: deviations, conflicts of interest and data integrity

Anthropic's clinical-trial-protocol skill, in the life-sciences repository, asks about data integrity both when a protocol deviation is classified and when an investigator's conflict of interest (COI) is assessed. These questions follow its guidance.

## When a deviation has occurred

**Did it affect a participant's safety, rights or welfare?** If so, it is major. Giving the wrong dose and failing to obtain informed consent are among the skill's examples of major deviations.

**Did it affect data integrity or study results?** If so, it is also major. The skill's remaining major examples are enrolling an ineligible participant and failing to report a serious adverse event (SAE).

**Were safety, rights and data integrity all unaffected?** Then the deviation is minor. A minor documentation error qualifies, as does a visit outside its window, provided that this is clinically acceptable.

**What response follows?** The cause is investigated by root cause analysis, and corrective action is put in place to prevent recurrence. Preventive action deals with potential deviations before they happen, and deviation rates are tracked to reveal systemic issues.

**Does the analysis change?** It can, because major deviations may exclude the participant from the per-protocol (PP) population.

## When a financial disclosure arrives

**Has the sponsor's review identified a potential COI?** If so, the sponsor assesses whether it could affect data integrity.

**Which mitigations are available?** The skill names four: increased monitoring, independent data verification, exclusion of the investigator from the study, and disclosure of the COI to the Institutional Review Board (IRB) and in publications.

**Does the IRB have a say?** It may review and approve, or it may require additional mitigation.